**Troubleshooting: permission problems with Managed Agents custom tools**

These entries cover custom tools in Claude Managed Agents, meaning tools that your application runs after an `agent.custom_tool_use` event.

**Symptom: a tool set to `always_ask` stopped requesting approval after an update.**
Updates replace the `tools` array as a whole. If the update included the custom tool but left out its `permission_policy`, the policy fell back to the default, `always_allow`, with no warning. Send the policy again each time an update sends `tools`.

**Symptom: a sync script reports that the agent always differs from its configuration.**
Reading an agent can return fields and default values that you never sent, so a full comparison finds differences where nothing needs changing. Limit the comparison to the fields you set yourself.

**Symptom: events have no `evaluated_permission` field.**
Check the platform. On Amazon Bedrock and on a self-hosted Claude Managed Agents server, the field is absent unless `permission_policy` is set on at least one custom tool of that agent. Set a policy on one or more of them.

**Symptom: a denied call ran anyway.**
If the tool is served by the SDKs' session tool runner or environment worker, look at the SDK version. Older versions can run all calls, even those that were denied. The latest SDK keeps an `ask` call waiting until your code sends its `user.tool_confirmation`. Upgrade before setting `auto` or `always_ask` on such a tool. The same upgrade supplies the types for the new permission fields.